Eager to get to the statistics, a project manager asks Claude to jump ahead and write the analysis and operations sections before the intervention details are done. An error appears where she expected protocol text.

The clinical-trial-protocol skill in Anthropic's anthropics/healthcare repository guards Step 4 (Clinical Protocol Operations and Statistics) with two checks. If Step 3 is not completed, the skill tells Claude to show an error that includes the current status:

```
Error: Step 3 must be completed first.
Current status: step_3_status = [status]
```

A second error appears if the required section files are missing, namely `waypoints/02_protocol_foundation.md` (Phase 2 output) and `waypoints/03_protocol_intervention.md` (Phase 3 output).

The fix follows from the message. She should complete Step 3 to generate the intervention details, make sure both files exist from Phases 2 and 3, and then run Step 4.